**Still on Claude Opus 4.5 here. On which platforms can it answer with thinking turned off?**

Claude Opus 4.5 shares its availability with Claude Opus 4.6 and Claude Sonnet 4.6. All three can turn off thinking through the Messages API on these platforms:

- Claude API
- Amazon Bedrock (bedrock-runtime)
- Claude Platform on AWS
- Claude Models on Google Cloud, both Anthropic managed and Google managed
- Microsoft Foundry (hosted on Anthropic)

Two platforms don't list them for this feature: Amazon Bedrock, which is a separate entry from bedrock-runtime, and Microsoft Foundry (hosted on Azure). On those two, models that are listed include Claude Opus 4.8, Claude Sonnet 5 and Claude Haiku 4.5. Thinking is turned off by setting `thinking.type` to the value that the model accepts.